An engineer building a company help bot pastes a link to a wiki on a private network address and asks Claude to summarize it. The link opens on his laptop, but the bot's fetch returns `url_not_allowed`.

In the Claude Messages API, the web fetch tool retrieves content from URLs, and this error code means that the URL was blocked. One cause is domain filtering rules, which include the organization's settings; the tool's domain filtering fields are `allowed_domains` and `blocked_domains`. The other cause is an Anthropic-side restriction, such as a private address, `robots.txt`, or a URL that appears to contain a credential the developer did not provide.

The wiki's private address matches one of those restrictions. For a public link with the same error, the engineer should review the domain filters and organization settings, then consider `robots.txt` and anything resembling a key or password in the URL.